**How Claude Code notifies you in the terminal**

Claude Code, Anthropic's command-line coding tool, fires a notification event at two kinds of moment: when Claude finishes a task, and when it pauses for a permission prompt. The event fires when you appear to be away from the terminal. Turned into a terminal bell or a desktop notification, it lets you start a long task and switch to other work until Claude is done or needs an answer.

What you get by default depends on the terminal emulator. When Claude Code detects Ghostty, Kitty or iTerm2, it sends a desktop notification, although iTerm2 displays it only once its alert settings are turned on. Apple Terminal is a special case in which the default makes no sound. Claude Code looks at the "Audible bell" option in your Terminal profile, sends a bell character if it finds the option off, and sends nothing otherwise. That bell character appears as a window flash, or as a Dock bounce while Terminal is in the background, provided the profile's "Visual bell" or Dock bounce option is on. Every other terminal receives nothing.

Two mechanisms change this picture. The `preferredNotifChannel` setting, given the value `"terminal_bell"` in `~/.claude/settings.json`, makes Claude Code send the bell character regardless of terminal or profile. To hear it in Apple Terminal, you also turn on **Audible bell** under **Settings > Profiles > Advanced**.

The second mechanism is a Notification hook, a configured command that runs when Claude needs your attention. It works in any terminal, can play a sound or run a custom command, and runs alongside the built-in notification without replacing it. Warp and the VS Code integrated terminal receive no desktop notification, so their users can choose either a hook or the bell.